Three weeks ago, an events team had Claude publish a vendor schedule from a thread in their Slack channel, and nobody has posted in that thread since. Omar now has a question about one row and worries that a note left on the page would go nowhere.

With Claude Tag, the silence is not an obstacle. A comment sent to Claude, using **Send to Claude** or an `@claude` mention, on a page published from a channel or a channel thread reaches the Claude session behind the Slack thread that published the page, even if that thread has been quiet for a while.

Omar should check two places for the answer, because Claude replies in the comment thread on the page, in the Slack thread, or both. If his comment goes unanswered, a message in the Slack thread reaches Claude.